A learner who wants to check their understanding while studying Claude on Amazon Bedrock gets 8 quizzes from Claude Academy's "Claude with Amazon Bedrock" course, the last being a final assessment, along with a completion badge on offer. Six quizzes cover the API, prompt evaluations, prompt engineering, tool use, Retrieval Augmented Generation and features of Claude. Number 7, which takes about 6 minutes and tests MCP material, is titled Quiz on Model Context Protocol.